**Aren't Bedrock and Claude Platform on AWS the same thing for OTel?**

*Beginner question. I see Claude Platform on AWS, Amazon Bedrock, and Amazon Bedrock (bedrock-runtime). I've been treating them as three names for one service. Does tracing differ between them?*

They are listed as separate platforms, and their OpenTelemetry (OTel) coverage splits two ways. All three can trace Messages API requests on every Claude model. Only Claude Platform on AWS also has tracing available for Managed Agents, again on all models. Amazon Bedrock and Amazon Bedrock (bedrock-runtime) each list the Messages API and nothing else. So an app that only sends Messages API requests has tracing available on any of them, and one that needs traces of Managed Agents sessions should use Claude Platform on AWS.